**Injecting a particular API key into the Anthropic Go client**

*My program already holds a key at runtime and has to use exactly that one. How do I give it to the client in Go?*

Pass it to the constructor as a client option. In the Anthropic Go SDK, `WithAPIKey` lives in the package `github.com/anthropics/anthropic-sdk-go/v2/option`:

```go
client := anthropic.NewClient(
    option.WithAPIKey("your-api-key"),
)
```

The string `"your-api-key"` is a placeholder for the value that your program holds. Reserve this form for a situation like yours, where one specific key must be injected. Otherwise call `anthropic.NewClient()` with no arguments, which resolves credentials from `ANTHROPIC_API_KEY`, `ANTHROPIC_AUTH_TOKEN` or an `ant auth login` profile. That default is the preferred setup for local development.